**Q: I use Claude in more than one organization and have shared voice recordings with Anthropic. Do I need to clear them org by org? And can I remove just one conversation's audio?**

One tap covers them all. "Delete shared recordings" in Claude for iOS or Android removes every voice recording you've shared, across every organization you use Claude in.

For a single conversation, delete that chat: any recording Anthropic kept from it is deleted along with it. Deleting your Claude account removes your shared recordings too. Note that turning off **Allow us to use your voice data** is different, because it stops new sharing but leaves previously shared recordings in place.